The digital-listing skill is one of the skills in Create Listing for Etsy, a Claude marketplace plugin. It creates an Etsy listing for a digital download such as a printable, template, pattern, SVG or planner, with clear file details and no shipping. The skill is used when the buyer receives files instead of a parcel.